A private equity associate doesn't want a full start-to-finish agent. He wants the typed shortcuts and task know-how for his line of work, and he would like to see what such a bundle contains before installing it.

The vertical plugins in the anthropics/financial-services repository are these bundles, grouped by financial-services vertical and installable on their own. Each one follows the same layout:

```
plugins/vertical-plugins/<vertical>/
├── .claude-plugin/plugin.json
├── commands/
├── skills/
└── .mcp.json
```

`.claude-plugin/plugin.json` holds the plugin's name, description, version and component discovery settings. `commands/` holds the slash commands, and `skills/` holds detailed knowledge and workflows for specific tasks. `.mcp.json` is the vertical's MCP file. The skills here are the sources; the named agents under `agent-plugins/` carry synced copies of them.